**Q: Once the model's REPL script has been allowed, my mod can run that same script itself under sec-default, can't it?**

It can't. Claude Code's sec-default mod, which stops a person's mod from carrying out the model's calls early, treats scripts more strictly than other calls. A REPL script the model sent stays remembered until the person's next prompt, whether it was allowed or not. If a person's mod does something that matches it, the match is refused with no rule asked. The reason is that an allow of a script rests on the session checking the calls the script makes. What a mod does instead is pass the script on with `next`.